Fatima maintains a popular Model Context Protocol (MCP) server and worries that a stranger could list a lookalike under her name. She has been asking users to compare checksums she posts by hand.

The MCP Registry, currently in preview, handles the question of origin with namespace authentication, which ensures that servers come from their claimed sources. Server names follow a reverse DNS format and are tied to verified GitHub accounts or domains. A name like `io.github.username/server` belongs to a GitHub account, and a name like `com.example/server` belongs to a domain. Only the legitimate owner of that account or domain can publish servers under the namespace. If Fatima publishes under her own GitHub namespace, nobody else can add a server there, and users can read the publisher from the name.